The HIPAA-ready configuration is one of the compliance credentials that Anthropic lists for commercial products such as Claude for Work and the Anthropic API. A BAA is available with it. Anthropic's wording for this entry is "HIPAA-ready configuration (BAA available)", and it sits beside ISO 27001:2022, ISO/IEC 42001:2023 and SOC 2 Type I & Type II. The statement is made about commercial products; Claude Free, Pro and Max are consumer products and are covered separately.